**Danger zone on a Linked billing app's Settings tab**

**Danger zone** is the part of a Linked billing app's **Settings** tab in the Claude Console that holds **Delete app**. Save or discard unsaved changes on that tab first, click **Delete app**, and confirm by clicking **Delete app** once more. The same job can start from **Delete** in the app's row menu on the OAuth apps page. Deletion unlinks every customer and is irreversible. Linked billing belongs to Claude Platform OAuth, which is in beta.